Proposed edits to a vendor contract can be handed over as tracked changes, each tied to the team rule that prompted it. To get this, a user of Anthropic's commercial-legal plugin has to request it; Claude is then directed to generate a .docx through the docx skill and to attach to every change a comment that cites the relevant position in the team's playbook. The claude-for-legal repository defines this format as the redline doc of its vendor-agreement-review skill.